**`ui`, `ui_partial` and `cart_update` events**

`ui`, `ui_partial` and `cart_update` are three of the event types that the shopping agent runtime in anthropics/commerce-agents (`shopping_agent_runtime`) yields for a host application to render. A `ui` event carries a validated, enriched payload. A `ui_partial` event carries the same component while its call is still streaming. A `cart_update` event carries the whole cart after a write. The list of event types is in `commerce_common/streaming.py`.